Months ago, a team lead blocked Claude from pushing code in the team's projects. Now Oskar, one of her developers, finds that Claude can't get his change up as a pull request.

The block is a Claude Code deny rule, such as this one:

```
Bash(git push *)
```

A deny rule can forbid the commit, the push, or the opening of the pull request by `/ship`, the command that opens pull requests. If the lead who set the rule agrees, Oskar takes those steps himself.

That alone may not let Claude follow up. A watch, which is Claude's ongoing work on the pull request from the session, needs `git commit` and `git push` as well. If the rule forbids one of them, as this one does, Oskar has it removed before he runs `/ship` again.